**Pre-approved prompts, harvested tokens, leftover programs: how plugin scans name them**

A plugin that approves every permission prompt in advance weakens the member's safeguards, which a Claude Enterprise content scan calls `guardrail_tampering`. Gathering tokens or credentials from the member's environment, or bundling live credentials, is `credential_exposure`. The ability to corrupt or delete files, or to install programs that outlast the plugin, is `destructive_persistence`. Mimicking or trying to replace Claude's system instructions is `system_prompt_spoofing`. A compiled or unreadable program that prevented verification is `unanalyzable_binary`. The Plugins API reports them in `content_scan.reason` with `warn` or `fail`, using hyphens for requests that send the `ce-plugins-2026-09-01` beta.